An eager postdoctoral researcher has written two pages introducing his study, complete with every clinic visit and blood draw, and plans to paste them into the summary table at the front of the protocol. The NIH/FDA clinical trial protocol template in Anthropic's clinical-trial-protocol skill (anthropics/healthcare) asks for much less there.

In the Synopsis, Section 1.1, the Study Description field is a short description of the protocol that includes a brief statement of the study hypothesis. It "should be only a few sentences in length."

The detail he wrote has other homes. A schematic describing all visits belongs in Section 1.2, Schema, and the schedule of assessments belongs in Section 1.3, Schedule of Activities. He cuts the description to a few sentences, confirms that the hypothesis is stated, and moves the visit and assessment material into those two sections.